A phone-support app for a bike shop injects live stock levels into its Claude API conversations. The developer wants to slip the stock note between two customer messages and asks whether that order is allowed.

The note is a mid-conversation system message: a `{"role": "system", ...}` entry in `messages`, accepted by models that support the feature. Such an entry must be either the last item in `messages` or be followed by an `assistant` turn. A user message directly after it breaks the rule, so the note goes after the customer's latest message. On the next request, the assistant's reply follows it, which keeps this Anthropic Python SDK history valid:

```python
messages = [
    {"role": "user", "content": "Do you have the red helmet?"},
    {"role": "system", "content": "Stock: 2 red helmets."},
    {"role": "assistant", "content": "Yes, two are in stock."},
    {"role": "user", "content": "Please hold one."},
]
```